A P/E (price-to-earnings) ratio of 10-50x, an EV/EBITDA of 8-25x and an EV/Revenue of 0.5-20x are typical ranges for testing whether multiples in a peer analysis are reasonable; EV stands for enterprise value. Each carries a caveat: P/E depends on growth rate, EV/EBITDA stays fairly consistent from one industry to another, and EV/Revenue varies widely by industry. The ranges are given by comps-analysis, the comparable company analysis skill in the market-researcher plugin of Anthropic's financial-services repository, as one of its sanity checks.